`status.type` on an External Storage, which is Anthropic's record of your customer-owned bucket in Enterprise Frontier Safeguards (EFS, in beta), becomes `draining` after the last workspace detaches through the Admin API. The Claude Console labels the same state **Draining**. Don't treat it as proof that writes have stopped: the status can show early, and it has no end date. Check the bucket itself instead, by sending test requests with no sensitive data from each workspace and listing `slab/` until no new objects arrive.